**Disable API Key and Enable API Key**

Disable API Key and Enable API Key are a pair of beta endpoints in the Claude API. Disable API Key turns an API key off until it is enabled again. Enable API Key turns a disabled API key back on. Both are `POST` requests that identify the key by its ID in the path and differ only in the last segment:

```
POST /v1/organizations/api_keys/{api_key_id}/disable
POST /v1/organizations/api_keys/{api_key_id}/enable
```